**After I return my tool's output, what becomes of the web search Claude had queued alongside it? Do I need to trigger it?**

You don't trigger it separately. When Claude calls a server tool such as web search in parallel with a client tool that your code runs, the Claude Messages API returns `stop_reason: "tool_use"` and leaves the server tool waiting. Once your follow-up request delivers the client `tool_result` blocks, the API adds them to Claude's unfinished turn, runs the waiting server tool, and continues.

For a server tool that Claude called directly, the next response's `content` starts with that tool's result block, which for web search is `web_search_tool_result`. Code that parses this response should expect the result block first, with a `tool_use_id` that matches the call from the previous response.